**Every tool call through our Claude Enterprise MCP tunnel started failing right after an admin cleaned up the Certificates list. Will it recover on its own?**

No. If the admin revoked a certificate authority (CA) that an install still uses, requests on that install began failing the moment the revocation happened, and waiting won't fix it. An install is one cluster's or host's copy of the tunnel stack. The failures end in one of two ways: an Owner (Owner or Primary Owner) adds that CA again, or you replace the CA. Check added Docker Compose hosts in particular, because an added host uses its first host's CA. Before any future revocation, record each install's CA fingerprint and leave alone every CA that a remaining install or added host uses.